A product manager at a travel company keeps hearing two different complaints about a Claude-based agent. People typing in the app say answers take too long to finish, while callers say the line goes silent before anything is spoken. Those are two separate waits. The Claude Cookbook on latency optimization for the Claude API (November 2, 2026) found that no configuration was fastest on every measure, so it chose a setting per product by the wait that product's users feel. For the chat agent it ranked settings by p50 time to last token (TTLT), the median time until the entire final response arrives. For the phone line it ranked by p90 time to first token (TTFT), the 90th-percentile time until any response appears. In both cases the rule was the same: the fastest setting that meets the quality bar, 95% correct on its eval, wins.